Rosa writes grant reports for a food bank, and every month she pastes the same formatting notes into Claude. A custom skill ends the pasting. It is a folder holding a `SKILL.md` file of instructions, which Claude loads when a task matches the skill's description.

Her notes can't go in by themselves, though. `SKILL.md` must start with YAML frontmatter, a metadata block between two `---` lines, and that block needs two required string fields: `name` and `description`. Everything after it is the markdown instructions Claude follows once the skill loads. Rosa saves this file in a folder called `grant-report/`, because the folder name has to match `name`:

```markdown
---
name: grant-report
description: Format monthly grant reports for funders. Use when drafting or editing a grant report.
---
Open with the number of households served.
List spending by program.
End with next month's goals.
```